A wedding photographer lets her assistant software look for an open day for a client consultation. The answer says Thursday is available, though she half remembers a venue walkthrough that day. Can an availability answer simply be wrong?

It can, according to the chain-seams guide in Anthropic's Small Business plugin. The guide warns that `suggest_time`, a scheduling tool, can return a day as available when that day has a real conflict on it. Anything that trusts the answer would propose a slot straight over an existing meeting, or even book one. The owner would not find out until they had double-booked themselves.

For that reason the guide tells Claude never to propose or book a time on a suggestion tool's answer alone. Claude is to read the actual events for the candidate day and confirm that the window is clear before showing the photographer a time.